**`claude auth` subcommands and fail-closed startup in Claude Code**

`claude auth` subcommands, such as `claude auth login`, are exempt from two startup exits in Claude Code: the `forceRemoteSettingsRefresh` check, which quits when server-managed settings can't be freshly fetched, and the startup exit for clients signed in through a Claude apps gateway. The exemption lets users re-authenticate when expired credentials caused the settings fetch to fail.

```bash
claude auth login
```